**Letting a Bedrock agent use its session's memory stores**

For an agent to read from and write to the memory stores attached to its session, it needs the memory tools. In the Claude Managed Agents beta on Amazon Bedrock, one short entry in the `tools` array of `POST /anthropic/v1/agents` turns all of them on, each under `always_allow`:

```json
{"type": "memory_toolset_20261030"}
```

No other field is necessary for that result. This entry is the memory toolset.